**Code review: a budget helper that removes the cap by accident**

This Python helper adjusts the budget of a Claude Managed Agents session (beta, `anthropic>=0.121.0`). A session budget is an enforced cap on the session's list cost, meaning its token cost at public list prices.

```python
import anthropic

client = anthropic.Anthropic()
BETAS = ["managed-agents-2026-04-01"]

def set_cap(session_id, budget=None):
    return client.beta.sessions.update(session_id, budget=budget, betas=BETAS)
```

**Blocking issue: the default argument.** The author meant `budget=None` as "no change". On `sessions.update`, passing `None` and leaving `budget` out are two separate requests. An absent `budget` preserves the current cap. An explicit `None` removes it. Calling `set_cap(session_id)` therefore uncaps the session from that point on, the returned object's `budget` field reads `None`, and the removal cannot be undone.

**Requested change.** Split the two intentions so that removal is always deliberate:

```python
def change_cap(session_id, amount):
    return client.beta.sessions.update(
        session_id,
        budget={"type": "limit", "max_list_cost": {"currency": "USD", "amount": amount}},
        betas=BETAS,
    )

def remove_cap_permanently(session_id):
    return client.beta.sessions.update(session_id, budget=None, betas=BETAS)
```

The `amount` is a string in cents, so `change_cap(session_id, "500")` sets a $5.00 cap.

**Second issue: error handling.** `change_cap` is safe to call repeatedly, since the cap can move up or down as many times as needed. The one constraint is that `max_list_cost` must stay above the list cost the session has already consumed. A value at or below that figure is rejected with a 400, which the Python SDK raises as `anthropic.BadRequestError`. Callers that lower a cap should catch it.

**Suggestion.** Where a caller only wants more headroom, use `change_cap` with a higher amount. A raised cap can be lowered again afterward, whereas `remove_cap_permanently` is a one-way door.